**Keeping a conversation going when the Claude API refuses a thread**

An application using message threads (beta, Messages API) through the SDK helper sees two errors directly under default settings: `thread_fingerprint_mismatch` and `thread_unsupported_request`. For the second, a fallback exists in which the refused turn and everything after it are sent with no `thread` field. That fallback is chosen when the helper is created, with the value `continue_unthreaded`. Python spells the option `unsupported_request_behavior="continue_unthreaded"`. TypeScript (`@anthropic-ai/sdk` 1.2.0 or later) writes it this way:

```typescript
const thread = client.beta.messages.thread({
  model: "claude-opus-5-6",
  max_tokens: 16000,
  unsupportedRequestBehavior: "continue_unthreaded",
});
```